**Measuring a legacy system: runtime and scale in modernize-assess**

The code-modernization plugin for Claude Code, kept in Anthropic's `claude-plugins-official` repository, includes a `modernize-assess` command. In single-system mode it has Claude assess the code in `legacy/$system`, where `$system` is the system's name, and write `analysis/$system/ASSESSMENT.md`. That document has nine sections: Executive Summary, System Inventory, Architecture at a Glance, Production Runtime Profile, Technical Debt (top 10), Security Findings (a CWE table), Documentation Gaps (top 5), Relative Scale and Recommended Modernization Pattern. The summary runs 3–4 sentences and covers what the system is, how big and how risky it is, and the headline recommendation.

Two of these sections carry measurements, and each comes with a condition.

The Production Runtime Profile depends on telemetry, which makes the step behind it optional. Telemetry can come from an APM MCP server, from batch logs, or from runtime exports that the user can supply. When it exists, Claude is told to gather p50/p95/p99 percentile figures for the key jobs or routes and to tag each functional domain with its wall-clock cost and its p99/p50 variance. The domain with the highest variance is called out as the operational risk, and a small Runtime Profile table is included. When there is no telemetry, the section reads "no telemetry available" and the command moves on.

Relative Scale reports KSLOC (thousands of source lines of code) and the COCOMO index, a relative size measure whose formula in the command is `2.94 × KSLOC^1.10`. Both exist for ranking the system against other systems. The section must say plainly that it is not a timeline or a cost, and it prints no person-months, schedule, cost or date.